# Worked example: two enrollment figures for one trial

Suppose Claude is drafting an asset-comps analysis under `asset-comps/references/04-writing-style.md`, the style guide in Anthropic's anthropics/life-sciences repository. A press release and ClinicalTrials.gov give different enrollment numbers for the same trial.

**Identify the trial.** The guide calls for the NCT number (the ClinicalTrials.gov identifier) as a clickable link, with the trial name or acronym if available. Any results quoted would link to the publication if published, to ClinicalTrials.gov if posted there, or to a company press release if no other source exists.

**Show the disagreement.** When sources disagree, the guide says to cite both and explain. Its sample case uses these illustrative figures:

```markdown
The press release reports [200 patients](source1), while ClinicalTrials.gov shows [180 enrolled](source2).
The registry figure of 180 is used.
```

For ranking sources, the guide defers to the priority order in `00-research-standards.md`, so that research and writing resolve conflicts the same way.

**Check the links.** The sample satisfies the "one claim per link" rule: each number carries the link of the document that states it, facts from different sources are linked separately, and the linked words claim no more than their documents do. If Claude noted the gap of 20 patients, it would flag the subtraction as its own ("by our arithmetic…") and keep it outside either link and not straight after one.

**Fit the house style.** The guide asks for the voice of an industry-trained analyst who presents facts clearly and completely. Each section opens with its finding, exact figures appear with comparator and population, whatever remains unknown is said plainly, and comparisons are placed in tables.